The `/ip-clause-review` skill in Anthropic's claude-for-legal repository lists moral rights among the jurisdiction-specific issues to flag in an agreement. According to the skill, EU member states, Canada and much of the civil-law world recognize moral rights, namely paternity and integrity, and these rights may not be fully assignable or waivable. It describes US recognition as narrow, citing VARA (the Visual Artists Rights Act), which applies to visual art.